A base branch that is missing from your clone doesn't need a manual fetch before a Claude Code ultrareview, because Claude Code gets it from origin and then compares. The comparison can still find no common commit, and one of two hints then appears. One says the branch was fetched from origin but shares no history with HEAD, and asks you to pass your real base with `/code-review ultra <branch>`. The other, shown when Claude Code can't determine whether the clone is shallow, recommends `git fetch --unshallow origin`. Both belong to the `Could not find merge-base` error.